Reviewing an agreement for what both parties owe, then validating expectations before closing and tracking them after closing, is the work of Foley & Lardner's Obligations Checker. Surfacing potential gaps in how a company approaches AI governance is the work of Goodwin's AI Governance Benchmark. Both came out of Anthropic's partnerships with law firms and legal tech companies, and Anthropic stated on October 28, 2026 that Legora and Orrick had further contributions on the way. These interactive tools are artifacts in the Claude for Legal gallery.